Clock drift was the first suspect when a developer at a solar-panel installer opened a trace of the site-assessment agent. A tool call's bar began before a model request and ended after it, as if two servers disagreed about the time. He started writing a cleanup step to trim the bars so that they sit end to end.

The cleanup would distort valid data. With async tools in Claude Managed Agents, which is in beta under the header `managed-agents-2026-04-01`, the OpenTelemetry span of a call that the API runs can overlap model requests. Overlap alone is therefore no evidence of bad timestamps.

He should keep the recorded start and end times, and his viewer should allow a call and a model request to occupy the same interval. The call's span still belongs under the turn span in which the call runs, as its child.